A publisher's fact-checking assistant is being built on Claude Opus 5.6, and the developer looks for a way to govern how much the model reasons per manuscript and what each check costs.

Claude Opus 5.6, made for long-running agentic coding and knowledge work, has adaptive thinking always on. The effort parameter is therefore the main control for both the amount of thinking and the cost of a request. All five levels are supported: `low`, `medium`, `high`, `xhigh` and `max`. Start with the default, `medium`, and set it explicitly, as in this Python Messages API call:

```python
client = anthropic.Anthropic()

response = client.messages.create(
    model="claude-opus-5-6",
    max_tokens=4096,
    messages=[{"role": "user", "content": "List the checkable claims in this paragraph: ..."}],
    output_config={"effort": "medium"},
)
```

Then test other levels on real manuscripts. Use `low` where quality holds, and a higher level where the quality gain is worth the cost.